A platform engineer named Olu suspects that his long Claude Code conversations keep missing the cache, and he wants evidence on screen. The status line, a bar that shows the output of a shell script given session JSON on stdin, can supply it through the `prompt_cache` object. That object reports prompt cache statistics for the main conversation and requires Claude Code v2.1.251 or later.

It contains `warm`, `caching_observed`, `ttl` (for example `"1h"`), `expires_at`, `requests`, `misses`, `expected_rebuilds`, `hit_ratio`, `cache_write_tokens`, `miss_recache_tokens`, `last_miss_at`, `last_miss_cause`, `miss_causes` and `recache_tokens_if_cold`.

The whole object appears only after the main conversation's first API response. In a fresh session there is nothing to read yet, so Olu prints the segment only when the object exists:

```bash
jq -r 'if .prompt_cache then "hit ratio \(.prompt_cache.hit_ratio), misses \(.prompt_cache.misses)" else empty end'
```